The gotchas file of the cash-flow-snapshot skill, in Anthropic's Small Business plugin, warns that CSV column names are inconsistent across accounting exports. It reports that QuickBooks CSV exports use "Transaction Date", "Amount" and "Transaction Type", while Wave uses "Date", "Amount" and "Account Type". Requiring exact column names like "Date", "Amount", "Type" is marked as the bad approach, since rigid parsing fails silently.